# Worked example: reading the response from Revoke API Key

Suppose a developer calls the Claude API's beta Revoke API Key endpoint, `POST /v1/organizations/api_keys/{api_key_id}/revoke`, and sets its one path parameter, the string `api_key_id`, to `apikey_01BcDeFgHjKmNpQrStUvWxYz`. The example 200 response for the endpoint is this API key object:

```json
{
  "id": "apikey_01BcDeFgHjKmNpQrStUvWxYz",
  "created_at": "2024-10-30T23:58:27.427722Z",
  "created_by": {
    "id": "user_01WxYzAbCdEfGhJkMnPqRsTu",
    "type": "user"
  },
  "expires_at": "2024-10-30T23:58:27.427722Z",
  "key_type": "user",
  "name": "Developer Key",
  "partial_key_hint": "sk-ant-api03-R2D...igAA",
  "principal": {
    "type": "user_actor",
    "user_id": "user_01WxYzAbCdEfGhJkMnPqRsTu"
  },
  "scope": {
    "type": "workspace",
    "workspace_id": "wrkspc_01AbCdEfGhJkLmNpQrStUvWx"
  },
  "status": "active",
  "type": "api_key"
}
```

**Which key is this?** Three fields help answer that. The `id` begins with `apikey_` and is the kind of value that goes in the URL. The `name` is "Developer Key". The `partial_key_hint` is a shortened form, `sk-ant-api03-R2D...igAA`, with the middle elided.

**What kind of thing is it?** The top-level `type` is `"api_key"`, and `key_type` is `"user"`. These are separate fields with different values.

**What is nested?** Three fields hold objects, each with its own `type`. In `created_by`, the user's identifier sits under `id` and the type is `"user"`. In `principal`, the identifier sits under `user_id` and the type is `"user_actor"`. In `scope`, the type is `"workspace"` and the identifier is `workspace_id`. Parsing code has to use `created_by.id` but `principal.user_id`, even though both hold the same value in this example.

**What about the rest?** `created_at` and `expires_at` are timestamps. The `status` here reads `"active"` as a sample value; a key that has been revoked has the status `archived`.